Samir, a grants officer at a conservation charity, rarely edits his colleagues' plans. He mostly needs to look things up: what is on a board, how a project stands, who belongs to which team and what people posted recently. He asks which parts of an assistant integration serve that kind of lookup.

The monday.com connector listed in the Claude marketplace has tools for reading and finding information, including:

```
get_board_items
get_board_and_project_status_insights
get_updates
list_users_and_teams
list_automations
get_user_context
search
get_monday_knowledge
```

Going by the names, Samir's four questions line up with `get_board_items`, `get_board_and_project_status_insights`, `list_users_and_teams` and `get_updates`. The tool for searching is simply called `search`. The remaining three are `list_automations`, `get_user_context` and `get_monday_knowledge`; the connector lets agents answer questions using monday.com's official knowledge base.